**Q: Where does the legal-clinic `/deadlines` skill get our clinic's settings, and where do the deadlines themselves get saved?**

A: Two files in one directory handle this for the legal-clinic plugin in Anthropic's claude-for-legal repository:

```
~/.claude/plugins/config/claude-for-legal/legal-clinic/CLAUDE.md
~/.claude/plugins/config/claude-for-legal/legal-clinic/deadlines.yaml
```

`CLAUDE.md` holds the clinic's configuration. The `deadlines` skill reads the jurisdiction, practice areas, deadline warning days (default 14/7/3/1) and supervising attorneys from it, and loading it is the first step of the skill's workflow. `deadlines.yaml` is the ledger, the file where deadline entries live. Running `/deadlines --add` writes a new entry there after a duplicate check, and the skill tells Claude to confirm any write before committing it.